Aisha maintains a recruiting platform where candidates enter video interviews from the browser. Recruiters paste in meeting IDs with spaces between the digit groups, and some candidates can't get in. She suspects the authorization step.

The Zoom plugin in Anthropic's knowledge-work-plugins repository lists typical Zoom Meeting SDK signature mistakes in its reference "Forum-Derived Top Questions (Meeting SDK)". The first fits her case: a meeting number in the wrong format, containing non-digit characters. The fix is to strip the formatting. If that doesn't resolve it, she can check whether the payload's `exp` field is too long or too short, and whether there is clock skew between client and server. The last mistake is mixing up credentials: a Meeting SDK signature and REST API OAuth or JWT app-type tokens are different things.